**Q: For posting build notifications from our CI/CD pipeline into Zoom chat, I figured I'd need the Chatbot API, since no human is typing them. Is that the recommended choice?**

The recommendation points the other way. In its quick decision table, the Zoom plugin's `build-zoom-team-chat-app` skill assigns "Send notifications from scripts/CI/CD" to the Team Chat API, along with "Automate messages as a user." With the Team Chat API, the pipeline's notification appears as sent by the authenticated user, and the app authenticates with User OAuth through the `authorization_code` flow. The same table assigns interactive work, such as buttons, forms and slash commands, to the Chatbot API.